**Q: Finance wants a number. We expect 50 million tokens in and 5 million out each month on Claude Opus 5.5. Also, the batch discount only covers input, right?**

The discount covers both directions. Claude Opus 5.5 (`claude-opus-5-5`) has a base price of $4 per million input tokens and $20 per million output tokens, often written as $4 / $20 per MTok. The Batch API takes 50% off input and output alike.

At base prices, your month is 50 × $4 = $200 for input plus 5 × $20 = $100 for output, or $300 in total. Sending all of that traffic through the Batch API halves both lines, to $100 and $50, for a total of $150.

These figures ignore prompt caching, which has separate write and read rates.